"So keeping it in our own bucket is free?" a product manager asks the developer of a high-traffic trivia app. The accurate answer has two halves. The feature is customer-owned storage under Enterprise Frontier Safeguards (EFS, in beta), which keeps workspace data in an Amazon S3 or Google Cloud Storage bucket in the company's own cloud account. Anthropic charges nothing for it. The cloud provider does charge, because the bucket and its encryption key are the company's resources. The provider's bill covers storage, reads, writes, and key operations, and it adds network transfer wherever that applies. The developer should put those five items in the app's cloud budget and leave the Anthropic line for this feature at zero.